The host of a Zoom Video SDK for Web session can turn captions off for everyone and can lock the transcription language. Each action is reversed by calling the same transcription client method again with `false` in place of `true`. According to the transcription guide in the Zoom plugin for Claude, captions are switched with `disableCaptions()`, and the language lock is set with `lockTranscriptionLanguage()`.

```javascript
const transcriptionClient = client.getLiveTranscriptionClient();

// Host can disable captions for everyone
await transcriptionClient.disableCaptions(true);

// Host can lock the transcription language
await transcriptionClient.lockTranscriptionLanguage(true);
```